The versioning policy of the Anthropic Python SDK includes an exception based on expected impact. The `anthropic` package generally follows Semantic Versioning (SemVer), but a backward-incompatible change may be released as a minor version when it isn't expected to impact the vast majority of users in practice. Such a change is still incompatible, so an application with an unusual usage pattern could be among those affected.